A Node.js backend for a wedding-planning site handles chats that run to dozens of turns about venues, menus and guest lists. Its developer wants each request to contain just the couple's latest message.

Message threads fit this: the Messages API beta keeps the conversation on the server for a short time. The thread helper in TypeScript `@anthropic-ai/sdk` 1.2.0 or later adds the beta header and tracks the turns:

```typescript
import Anthropic from "@anthropic-ai/sdk";

const client = new Anthropic();

const thread = client.beta.messages.thread({
  model: "claude-opus-5-6",
  max_tokens: 16000,
  cache_control: { type: "ephemeral" },
  system: "You help couples plan their wedding.",
  unsupportedRequestBehavior: "continue_unthreaded",
});

await thread.send({ role: "user", content: "We expect 80 guests." });
const reply = await thread.send({ role: "user", content: "Buffet or plated dinner?" });
```

The `thread(...)` call takes no `await`, while every `thread.send` does. With `continue_unthreaded`, the helper sends without `thread` if the API refuses threads. It keeps the conversation in memory only.